Imagine that every failing case a developer studied now passes after some edits to a Claude-powered app. That progress is evidence of the iteration process only, because the edits were chosen with those very cases in view. To state what the effort achieved, compare the app's score on the test set with where it stood before any changes. Eval hill-climbing through `/claude-api hillclimb` treats this test-set delta versus the starting point as the number that matters at the end.